A purchasing lead has two recurring questions: what needs attention in each warehouse this week, and which vendors are getting less reliable. The `weekly-report` skill in StockPilot, Anthropic's workshop project in the anthropics/cwc-workshops repository, answers them with two different reports.

The Weekly report falls on Monday and is triggered by "the report" or "weekly review". Per warehouse, it gives the top concerns, the open purchase orders (POs) aging past their lead time, and the SKUs that have been below their reorder point for more than 5 business days.

The Monthly report is triggered by "supplier review". It covers suppliers whose on-time rate slipped and SKUs whose primary supplier may need changing. Her first question therefore calls for the Weekly report, and her second for the Monthly one.